A backend engineer is wary of letting several automated workers loose on one codebase at the same time. What happens, she asks, if two of them edit the same function?

In a redesigned Claude project (in beta in Claude Code as of September 17, 2026), the work is done by threads, and each thread is a Claude Code cloud session working on its own branch and its own copy of the repo. A coordinator directs the threads and keeps the work organized, but overlap is still possible. Anthropic states that if any threads work on the same code, the overlap is resolved as a merge conflict, just like with any other PR. Her two-edits scenario would therefore surface in the form she already knows from reviewing pull requests.